An analyst at a mobile game studio explores a very large table of player events, and every exploratory query scans far more data than she needs. She wants a few standing habits written into the studio's data analysis skill.

The generated skill template of the data-context-extractor skill, in the data plugin of Anthropic's anthropics/knowledge-work-plugins repository, lists three under Troubleshooting:

```markdown
### Performance Tips
- Filter by `[PARTITION_COLUMN]` first to reduce data scanned
- For large tables, use `LIMIT` during exploration
- Prefer `[AGGREGATED_TABLE]` over `[RAW_TABLE]` when possible
```

The first tip comes with its reason: filtering on the partition column first cuts the amount of data scanned. The second applies to large tables while exploring. The third favors an aggregated table over the raw one, when that is possible. In the studio's version, the brackets are replaced with its real partition column and table names.